Before creating a cloud sandbox configuration for a Claude agent, a developer needs the right beta header on the request, since cloud sandboxes are in beta on the Claude API, Claude Platform on AWS, and Claude Models on Google Cloud (Anthropic managed). For Managed Agents environments of `type: cloud`, the required value is the product name followed by a date:

```
managed-agents-2026-04-01
```